**Q: We're struggling to get our crews to use AI at all. What did TAMKO do early on to get people using it?**

TAMKO Building Products combined a mandate with peer examples. In January 2025, its manufacturing VP told people to use AI ten times a day and get used to it. In July 2025, the roofing manufacturer held its first virtual AI Summit, where 16 of its own employees presented real use cases and more than 200 employees dialed in.

CEO David Humphreys told Anthropic that every summit asks the same three questions: what was the business problem, how was AI applied, and what was the value? At the time of the interview TAMKO had run five summits, and the most recent was its first to feature agents doing real work.